Neither of Claude Desktop's preinstalled programs on a Linux SSH host, the remote server or Claude Code, should be run until ownership, modes and checksums pass inspection. Passing means `root:root` with mode `755` or `555` on both files and every folder up to `/`, and SHA-256 values equal to those saved at download. Only `/`, `/usr` and `/usr/libexec` may be stricter, provided SSH users can still enter them. After any mismatch, fix the item and restart the check. It runs in `sh` under an SSH user's account, using `stat` and `sha256sum`:

```bash
HELPER="<SSH helper version>"
CODE="<Claude Code version>"
P=/usr/libexec/claude-desktop-ssh
stat -c '%U:%G %a %n' / /usr /usr/libexec "$P" "$P/srv" "$P/srv/${HELPER:?}" "$P/srv/${HELPER:?}/server" "$P/ccd-cli" "$P/ccd-cli/${CODE:?}"
sha256sum "$P/srv/${HELPER:?}/server" "$P/ccd-cli/${CODE:?}"
```